So that a customer's entries survive a page reload around a Zoom co-browsing help session, a form can save a draft before assistance starts. The approach builds a `FormData` from the form, converts it to JSON and keeps it in `localStorage` as `"form_draft"`; after a reload, each field located by a `[name="..."]` selector gets its saved value again. The Zoom plugin's Form Completion Assistant use case, in anthropics/knowledge-work-plugins, calls this practice "Progress Preservation".

```javascript
// Before assistance
const formData = new FormData(document.getElementById("loan-application"));
localStorage.setItem("form_draft", JSON.stringify(Object.fromEntries(formData)));

// On page reload
const saved = localStorage.getItem("form_draft");
if (saved) {
  const data = JSON.parse(saved);
  Object.entries(data).forEach(([name, value]) => {
    const field = document.querySelector(`[name="${name}"]`);
    if (field) field.value = value;
  });
}
```